A logistics startup routes work among several Claude models. `claude-haiku-5-5` handles shipment status lookups, `claude-sonnet-5-6` drafts carrier emails, and `claude-opus-5-6` untangles disputed deliveries. The backend developer wants old lookup output trimmed from long threads and has started sketching a homemade trimmer for any model that lacks a built-in option.

That fallback isn't needed. Context editing, which selectively clears tool results or thinking blocks from conversation history on the server, is available on all supported Claude models, these three included. It is a beta feature, so requests carry the header `context-management-2025-06-27`.

With the Python SDK, the router changes the model name and passes the same edit:

```python
response = client.beta.messages.create(
    model=chosen_model,
    max_tokens=4096,
    messages=messages,
    tools=tools,
    betas=["context-management-2025-06-27"],
    context_management={"edits": [{"type": "clear_tool_uses_20250919"}]},
)
```